# Problem set: prompt cache arithmetic on Claude models

Prompt caching bills two events separately: writing input tokens into the cache and reading them back. Prices below are per million tokens (MTok).

**Problem 1.** Claude Sonnet 5.6 has a base input price of $2. What does a cache read cost?

*Answer:* $0.10. Claude Sonnet 5.6 belongs to the group charged 5% of base input, with Claude Sonnet 5.5, Claude Opus 5.6, and Claude Opus 5.5.

**Problem 2.** Claude Opus 5.6 costs $4 input and $20 output, double the $2 and $10 of Claude Sonnet 5.6. Claude Fable 5.2 costs $8 and $40, four times Sonnet 5.6. Is a Fable 5.2 cache read twice as expensive as an Opus 5.6 read?

*Answer:* No. Opus 5.6 reads cost 5% of $4, which is $0.20. Fable 5.2 sits in the 2.5% group with Claude Fable 5.1, Claude Mythos 5.2, and Claude Mythos 5.1, and 2.5% of $8 is also $0.20.

**Problem 3.** A formula applies 10% to every model. Where is it correct?

*Answer:* Only for models outside the 5% and 2.5% groups. On Claude Sonnet 5.6 it would give $0.20, twice the real price.

**Problem 4.** On Claude Sonnet 5.6, a 100,000-token prompt is written to the cache once and read nine times. Compare the input cost with sending it uncached ten times.

*Answer:* Writes cost more than base input: $2.50 for the 5-minute cache and $4 for the 1-hour cache.

- Uncached: 10 × 0.1 × $2 = $2.00
- 5-minute cache: $0.25 + 9 × $0.01 = $0.34
- 1-hour cache: $0.40 + 9 × $0.01 = $0.49

Both cached totals assume that all nine later requests are cache reads.